# The four stages of the Claude Cookbook vulnerability detection agent

The vulnerability detection agent, a Python tutorial for the Claude Agent SDK published in the Claude Cookbook on April 22, 2026, looks for memory-safety bugs in C code. It runs on `claude-opus-4-7` against `canary.c`, a small file with planted bugs. Pointing it at any real target requires authorization to assess that code.

The pipeline has four stages: threat model, find, triage and report. Exploration of the code is done by Claude Code's built-in file tools, and the stages use two different SDK entry points.

**Threat model.** This stage is one multi-turn session with `ClaudeSDKClient`, the SDK's interface for conversations. A bootstrap turn comes first and an interview follows. The interview needs the bootstrap turn in context, which is the reason for a persistent session.

**Find, triage and report.** Each of these is a single `query()` call, the SDK's one-shot interface. None of the three needs another stage's tool transcript, so stateless calls are the simpler choice. What one stage produces reaches the next as text inside its prompt.

Two of these boundaries have their own reasons. Triage is kept apart from finding because the find agent is tuned for recall, and its output usually includes duplicates and occasionally a finding that does not hold up. Checking and scoring each finding again, independently of the agent that raised it, is an inexpensive way to catch overconfidence.

Reporting is separate because issue trackers, dashboards and SIEMs consume structured data. The last `query()` is toolless: it takes the triaged findings and rewrites them as JSON that conforms to an explicit schema.